**Worked example: tightening a Claude Code lock in three steps**

A developer's machine has a personal skill in `~/.claude/skills/` whose frontmatter declares both `hooks` and `allowed-tools`, a project command in `.claude/commands/`, a project agent in `.claude/agents/` with a frontmatter hook, and a user-added MCP server that supplies skills. An administrator changes the managed setting `strictPluginOnlyCustomization` three times.

**Step 1: `["hooks"]`.** The frontmatter hooks of the skill and the agent stop running, yet both still load because their own surfaces are unlocked. The skill declares `hooks`, so it loses the pre-approval that `allowed-tools` gave it, and the developer gets permission prompts for the listed tools. Running in a subagent through `context: fork` would preserve the pre-approval, as would declaring no `hooks`.

**Step 2: `["hooks", "skills"]`.** The personal skill and the project command are gone. The skills lock covers `~/.claude/skills/`, `.claude/skills/`, `~/.claude/commands/`, `.claude/commands/`, and skills and commands under `--add-dir` directories. The MCP server's skills are blocked too, like those of any server that a user, a project, or `--mcp-config` adds. What remains is bundled skills, skills in the managed policy directory, skills from claude.ai connectors, and skills from plugins other than skills-directory plugins (plugin folders under `~/.claude/skills/` or `.claude/skills/`).

**Step 3: add `"agents"`.**

```json
{
  "strictPluginOnlyCustomization": ["hooks", "skills", "agents"]
}
```

Now the project agent stops loading, along with anything in `~/.claude/agents/` or `--add-dir` directories. The developer can still use built-in agents, agents in the managed policy directory, and agents from plugins other than skills-directory plugins. The `"mcp"` surface is the only one left unlocked.